**Why the student handout needs no redaction**

A teacher can give students their copy of a math check without blacking anything out when the items were written a single time and reused in both the handout and the teacher guide. The two documents then show the same prompts, the same choices, the same order and the same figures. That write-once instruction to Claude belongs to the output guidance of `k12-check-for-understanding`, one of the skills in Anthropic's GitHub repository anthropics/k12-teacher-skills, which treats the reuse as the thing that makes the handout safe to distribute.